A graduate student in a speech lab is about to run a bot that saves unprocessed sound and picture frames from a practice session. She isn't sure where those files should land, or whether the folders must exist beforehand.

The Zoom plugin's guide to the Zoom Video SDK for Linux, published in anthropics/knowledge-work-plugins, includes this in its runtime setup. For raw data capture, meaning audio and video frames taken straight from the session, it says to create output directories, and it places them relative to the location of the binary. One command makes both:

```bash
mkdir -p bin/output/audio bin/output/video
```

In the guide's project layout, `bin/` holds the build output, so the two new folders sit beside the executable: `output/audio` for sound and `output/video` for frames. The guide's playback commands use those same relative paths, for example `output/audio/mixed_audio.pcm`.